"Why would I send a patch that changes nothing?" wonders a new hire at a music-licensing company, reading the migration plan for its self-hosted Claude Managed Agents sandboxes on Google Kubernetes Engine (GKE).

The empty merge patch is how existing objects get stored under the Agent Sandbox add-on's `v1beta1` API. After each environment's sandbox chart is switched, this loop reaches every sandbox, claim, template and warm pool in all namespaces:

```bash
for type in sandboxes.agents.x-k8s.io sandboxclaims.extensions.agents.x-k8s.io \
  sandboxtemplates.extensions.agents.x-k8s.io \
  sandboxwarmpools.extensions.agents.x-k8s.io; do
  kubectl get "$type" -A \
    -o jsonpath='{range .items[*]}{.metadata.namespace} {.metadata.name}{"\n"}{end}' |
    while read -r namespace name; do
      kubectl -n "$namespace" patch "$type" "$name" --type=merge -p '{}'
    done
done
```

Other applications that use Agent Sandbox need their objects migrated beforehand. If a patch is refused, the hire fixes the cause and reruns the loop until every line ends in `patched (no change)`. A missed object can't be read or deleted after `v1alpha1` is gone.